The AWS Agents plugin in the Claude plugin marketplace has skills for production hardening, the work of readying an AI agent on AWS for production use. Its listing names four topics under that heading: inbound auth, IAM, rate limiting and cold-start tuning. Hardening is the last item in the plugin's list of skills, after scaffolding with Amazon Bedrock AgentCore, tool connection, orchestration, memory, policies, evaluation, observability and debugging.